A store operations analyst asks the inventory agent how many units of an everyday item will sell over the next ten days, and wonders whether a plain average of recent sales is good enough. The `forecasting` skill in the StockPilot workshop (Code with Claude 2026, W5) says it is, but only under strict conditions. Path A, where the agent computes a rolling mean itself with code execution, applies when **all** four of these hold:

- the horizon is 14 days or less;
- the product's `is_seasonal` flag is 0;
- the product's `promo_next_month` flag is 0;
- the task doesn't mention a promo, holiday or trend change.

If her item has both flags at 0 and her request mentions none of those events, the ten-day horizon qualifies, and the forecast is just a rolling mean with no subagent involved.